Four teams at a logistics-training company each pinned a different model for their course simulators: Claude Opus 5.6, Claude Fable 5.2, Claude Opus 4.6 and Claude Sonnet 4.6. All four simulators need long role-plays condensed, with the trainee's last exchanges kept exactly. Management wants one shared platform.

For keep-tail compaction (beta, `compact-2026-09-04`), which summarizes older turns and sends recent ones verbatim after the summary, these four models have identical coverage. Five platforms list them all: the Claude API, Amazon Bedrock (bedrock-runtime), Claude Platform on AWS, Claude Models on Google Cloud (Google managed) and Microsoft Foundry (hosted on Anthropic). Plain Amazon Bedrock and Microsoft Foundry (hosted on Azure) list none of the four, which rules both out. Choosing bedrock-runtime means calling the InvokeModel API and sending the beta in the request body.